A note-taking app lets users ask Claude to tidy their Markdown files. One user has just deleted `recipes.md`, Claude asks to open it, and the server crashes on the missing path, ending the session.

The app gives Claude file access through the text editor tool, named `str_replace_based_edit_tool` on the Claude API. It is a client-side tool, meaning the app's own code carries out each command. When Claude tries to view or modify a file that doesn't exist, that code should catch the problem and answer with an error result, sent inside a `user` message:

```json
{"type": "tool_result", "tool_use_id": "toolu_01A09q90qw90lq917835lq9", "content": "Error: File not found", "is_error": true}
```

Here `tool_use_id` is the ID of the call that failed, `content` names the problem, and `"is_error": true` marks the result as a failure.